# Reading the Financial Summary of the S&P Global Corp Dev Tear Sheet

S&P Global's tear-sheet skill includes a Corporate Development (Corp Dev) profile for teams assessing an acquisition target. Its 3-year Financial Summary resembles the one in the skill's IB/M&A profile but gives added weight to R&D and capital efficiency.

**Main table.** Ten rows run across three fiscal years:

- Revenue
- Revenue Growth %
- Gross Margin %
- EBITDA
- EBITDA Margin %
- R&D Expense
- R&D as % of Revenue
- Capex
- Free Cash Flow
- FCF Conversion (FCF/EBITDA)

**What two of the rows signal.** The skill's reference holds that R&D intensity shows how much of the target's value sits in intellectual property (IP) as opposed to services. It treats FCF conversion, free cash flow divided by EBITDA, as a sign of integration complexity, on the reasoning that high-capex businesses are harder to integrate.

**When R&D is not broken out.** Claude is told to enter "Not separately disclosed" in the row instead of "N/A". The absence is informative, because it suggests that R&D may be embedded in cost of goods sold (COGS) or in selling, general and administrative expense (SG&A).

**Capital Structure.** A compact sub-table beneath the summary lists Total Debt, Cash & Equivalents, Net Debt and Net Debt / EBITDA, using balance sheet data already retrieved. One sentence follows to interpret leverage for an acquisition. The reference gives this model, in which LBO means leveraged buyout: "Net debt of $X represents Y.Yx EBITDA leverage, which is manageable for an investment-grade acquirer but would compound leverage in an LBO scenario."